**Q: New to Claude Code here. It can edit my files and run commands, so what protects me if it does something I didn't want?**

Claude Code has two safety mechanisms, and they handle different moments. Permissions act beforehand: they control what Claude may do without asking you. You set them by picking a permission mode (Auto, Manual, Accept edits or Plan) and through permission rules. Checkpoints act afterward: they are snapshots of the files Claude edits, and they let you undo file changes.

Keep the limit of checkpoints in mind. They cover file changes only, so an action against a remote system, such as a database, an API or a deployment, can't be undone that way. Permissions are your control for those.